**We've been managing tunnels with the Admin API at `/v1/organizations/tunnels` for a while. A colleague says those endpoints are gone. Did we miss a shutdown?**

No, they have not been shut off. The Admin API endpoints at `/v1/organizations/tunnels` have been superseded by the Tunnels API of the Claude API, whose paths sit under `/v1/tunnels`, but the older endpoints remain available during a migration window. When you move over, expect two conditions. The Tunnels API is in research preview, so it may change without a deprecation period, and its requests need the `anthropic-beta: mcp-tunnels-2026-06-22` header. Registering a CA certificate, for example, is done with `POST /v1/tunnels/{tunnel_id}/certificates`.